`x-should-retry` is a response header, valued `true` or `false`, that the Anthropic Ruby SDK obeys when deciding whether to retry a Claude API request. If the header is present, the SDK follows it instead of the status code. The pause between attempts lasts as long as the `retry-after` header says, or else the SDK uses a short exponential backoff.